`tiktoken`, `gpt-tokenizer` and similar tokenizers all give wrong token estimates for Claude models. Replacing one of these libraries with another of the same kind does not fix the count. `tiktoken`, which is OpenAI's tokenizer, undercounts Claude tokens by about 15-20% on typical text. The Claude API offers the `count_tokens` endpoint for accurate, model-specific counts.